The Get Compliance Role endpoint of the Claude API responds with a role object made of five fields: `id`, `created_at`, `description`, `name` and `updated_at`. A 200 response from `GET /v1/compliance/organizations/{org_uuid}/roles/{role_id}` looks like this example, with all five at the top level:

```json
{
  "id": "rbac_role_01SGBg3kEnZrdsVR2QmyJbvD",
  "created_at": "2025-03-12T18:22:41.123456Z",
  "description": "Full administrative access to organization settings and members",
  "name": "Organization Admin",
  "updated_at": "2025-03-14T09:05:17.456789Z"
}
```